**What a successful Plugin version upload sends back**

After a new Plugin version is accepted, the caller receives status 200 and a record of what was stored. Identifiers come in `id` and `plugin_id`; origin in `created_at` and `created_by`; manifest details in `description`, `display_name`, and `manifest_version`; and the rest in `components`, `content_scan`, `reach`, and `release_notes`. The twelfth field reads `"type": "plugin_version"`. This is the response of Create Plugin Version (`POST /v1/organizations/plugins/{plugin_id}/versions`) in the Plugins API, which Claude Enterprise organizations can use unless HIPAA readiness is enabled, and Claude Platform (Claude Console) organizations cannot.